A materials lab's notebook assistant hit its output limit halfway through asking for a spectrum analysis. The program saved the truncated request in the conversation and tried to run it with incomplete inputs.

In a loop for async tools on the Messages API, check `stop_reason` before storing anything. Only `tool_use` and `end_turn` let the loop go on. Any other value, for example `max_tokens`, which can cut a tool call short, means stop and leave that response out of `messages`. In Python:

```python
response = client.messages.create(model="claude-opus-5-6", max_tokens=16000, tools=tools, messages=messages)
if response.stop_reason not in ("tool_use", "end_turn"):
    print(f"Claude stopped early: {response.stop_reason}")
    return
```

An empty response stays out of the history as well, so guard the place that stores it:

```python
if response.content:
    messages.append({"role": "assistant", "content": response.content})
```

When a response is stored, it is stored with its whole `content`, because it can have thinking blocks.